A QA tester receives a ticket that says only "joining the meeting doesn't work." Before handing it to a developer, she wants a few fast observations that narrow down where the embedded Zoom meeting is breaking.

The Zoom plugin's Meeting SDK runbook, in Anthropic's knowledge-work-plugins repository, offers three quick probes. First, the signature endpoint should return JSON containing a non-empty signature. Second, the join call should return actionable SDK errors and not generic 404 HTML. Third, the browser console should show no obvious mixed-content or CORS blocks.

She can inspect the signature response, read what the join call returns, and open the console, then note in the ticket which probe failed. These probes belong to a preflight checklist meant to be run before deep debugging of a Zoom Meeting SDK integration.